An Owner at an engineering firm has approval to give the firmware team one shared monthly Claude amount and needs the steps. The feature is a pooled group budget, in beta on Claude Enterprise plans, and the group must already have a monthly spend limit.

1. Go to Organization settings > Usage.
2. Scroll to Spend limits and select the "By group/tier" tab.
3. Click the menu button to the right of the group and select "Edit limits."
4. Under Pooled monthly budget, select "Set amount." A suggestion based on the group's recent usage is filled in and can be changed.
5. Under Member monthly limit, click "Use" to apply the suggested limit, or enter a different one.
6. Click "Save."

If the member monthly limit is too low for the pooled budget, a warning appears with an option to raise it.